A person who runs meetups, leads a local group or is visible on Discord, Reddit or X fits what Anthropic calls a community builder. Hands-on experience with Claude Code or Claude Cowork, plus the ability to help others start and go deeper, marks a technical user. Excitement about Claude and Anthropic's mission, helping others learn and giving honest feedback define a Claude advocate. These are the three profiles Anthropic gives for Claude Community Ambassadors.